**Q: Does the handbook-updates skill refuse to go ahead if the edit cuts a benefit?**

It does not. The promise check in the `handbook-updates` skill of Anthropic's employment-legal plugin is the step that asks whether a change reduces something the old handbook version promised. If it does, the instruction to Claude is: "Flag this. Don't block it — but flag it." In the output, the promise check carries the flag along with a jurisdictional risk note, since the skill says some states treat handbook policies as contractual. The ready-to-publish checklist also includes an item, applying only to benefit reductions, for notice or consideration having been addressed.